Elena does quality testing for a webinar tool built on the Zoom Video SDK for Web. She wants the interface to hide buttons for features that aren't supported and to size the gallery to what can really be drawn.

The Stream object, available from `client.getMediaStream()` after joining, has capability checks for this. Four of them return booleans: `isSupportHDVideo()`, `isSupportMultipleVideos()`, `isSupportVirtualBackground()` and `isCapturingVideo()`, the last reporting whether video is being captured. `getVideoMaxQuality()` returns the maximum quality as a `VideoQuality` enum value. `getMaxRenderableVideos()` returns a number, the maximum count of videos that can be rendered, which she can use as the cap on gallery tiles.

```typescript
const hd = stream.isSupportHDVideo();
const multi = stream.isSupportMultipleVideos();
const vb = stream.isSupportVirtualBackground();
const maxTiles = stream.getMaxRenderableVideos();
const maxQuality = stream.getVideoMaxQuality();
```